A 1M-token context window is part of the Claude Sonnet 5 specification. Translating that size into text depends on the tokenizer, the component that splits text into tokens. With the current tokenizer, which arrived with Claude Opus 4.7, 1M tokens corresponds to roughly 555k words or 2.5M Unicode characters. Models from before that tokenizer fit about 750k words into 1M tokens.